A podcast platform uses Claude to write show notes from transcripts, and a second model scores the notes in testing. Asked for a budget, a developer reports one average token figure per episode. The transcripts range from five-minute clips to three-hour interviews, and the figure leaves out the scoring model entirely.

A cost estimate for a Claude eval measures tokens per case from the pilot rows, meaning the results of a small trial run of the real eval. The count for each case is input plus output. Because this eval is model-graded, the judge (the scoring model) adds its own input and output to the count.

The result is reported as a spread, `min / median / max` per case, and not just the mean. For the podcast set, those three numbers show how far a long interview sits from a short clip, which one average hides.